**Five SDK constructs for a stream's error event**

`SseException` in Java, `APIStatusException` in PHP, `APIStatusError` in Ruby, `StreamError::Event(error)` in Rust and `errors.As(stream.Err(), &apierr)` in Go all do the same job: each handles an error event that the Claude API sends inside a stream. In the Go form, `apierr` is a `*anthropic.Error` variable. The PHP and Ruby classes also catch every ordinary error response. None of these events matches a per-status class, because the event's HTTP status is the stream's 200 or is absent.

```go
var apierr *anthropic.Error
if errors.As(stream.Err(), &apierr) {
    // error event in the stream
}
```